**Q: `baseUrl` or `baseURL` for a new option in anthropic-sdk-typescript?**

`baseURL`. The repository's REVIEW.md sets the casing for PascalCase and camelCase names, and a word in the wrong case is reported as Important:

- An initialism goes in capitals (`APIKey`, `baseURL`), unless it starts a camelCase name (`apiKey`).
- `Id` is the spelling in an option or property (`userId`).
- A product name that isn't an initialism keeps its capitals (`GitLab`).

The rule applies to new hand-written public names, parameters and options. It does not apply to one that overrides or implements an existing name, or to one that is the same option on another client.